A maintainer doing spring cleaning wants to clear a pile of stale errors from Sentry in one go. The Sentry API reference in the sentry-api skill of Anthropic's claude-tag-plugins repository gives two warnings before she does. First, `DELETE` on issues is asynchronous and cannot be undone. Second, a bulk PUT that selects with `query=` instead of `id=` affects every matching issue, which may be more than the ones she had in mind. The reference says to double-check the query's scope first with a GET:

```
GET /api/0/organizations/{org}/issues/?query=is:ignored
PUT /api/0/organizations/{org}/issues/?query=is:ignored
```

She reviews what the GET returns and sends the PUT only if that set is right. To touch specific issues alone, she can select them with `?id=1&id=2`.